**If I disable dynamic workflows server-wide on self-hosted Claude Managed Agents, do existing agents just carry on without them?**

No. While dynamic workflows (the beta feature for agent-written scripts that start many agents) are off, you can't start a session with an agent that still has them. Prepare before changing the server setting:

1. List your agents, find those with multiagent type `multiagent_20261001`, and have their owners turn workflows off in the agent's workflow settings.
2. Check whether a scheduled deployment or a client uses an earlier version of one of those agents. If so, ask its creator to move to the new version.

After that, turn the feature off on the server.